A plant with only exported files and no live connectors can still get a morning production report from Claude for Manufacturing, provided the `data-consolidate` skill has built the consolidated dataset, which is the required primary input. A connected ERP, either Oracle NetSuite or Infor M3, is read for standard cost and open work orders. In-progress maintenance work orders come from a CMMS (maintenance management system) connector, with Limble as the worked example, or else from the maintenance export. No system of record is written to. These are the terms on which the `daily-production-report` skill runs.